The Simple Chat App, kept in the `simple-chatapp` folder of the anthropics/claude-agent-sdk-demos repository, is a demo chat application built on the Claude Agent SDK. It pairs a React frontend with an Express backend. The app exists for demonstration purposes and is not ready for production: running something like it for real users calls for further work on isolating the SDK, storing chats, syncing transcripts and authenticating users.